Priya runs IT for a logistics firm whose engineers use Claude Code in terminals, editors, the Desktop app and nightly scripts. She wants everyone limited to Sonnet and Haiku and wonders whether each tool needs its own control.

One setting covers all of them. `availableModels` is an allowlist of the models users can select:

```json
{
  "availableModels": ["sonnet", "haiku"]
}
```

Every Claude Code surface enforces the allowlist it receives, so Priya's real decision is how to deliver it. There are two mechanisms: server-managed settings from the admin console, and MDM or managed settings files deployed to machines. Both are enforced in the CLI and IDE, in Desktop local sessions, and in Agent SDK and non-interactive sessions. They reach different surfaces elsewhere, namely cloud sessions and Cowork, so she should check those separately if her teams use them.